Garden projects in a landscape-design assistant stay open for weeks, and each one uses a working model plus a second model that gives guidance. The developer wants both on the newest release without breaking projects in progress.

In the Messages API's advisor tool (beta), the working model is the executor. Once its model ID becomes `claude-fable-5-2`, the `model` inside the advisor tool definition has to become `claude-fable-5-2` or `claude-mythos-5-2` as well. That field lives in `tools`, so changing it is an edit to `tools`, and the change belongs in new conversations.

In an open garden project, sending earlier thinking blocks back after the swap fails the prefix check, which catches mid-conversation changes to `system`, `tools`, or earlier messages. The result is a 400 error, unless `prefix_mismatch_behavior` is `"drop_block"`. That setting needs the `thinking-binding-controls-2026-08-01` beta header and continues without the affected reasoning.